**Q: Worker crashed, and I can't tell whether the tool definition went through. Safe to send again?**

Yes, provided the definition is the same. Under the Claude API beta `inline-tools-2026-09-15`, a tool is defined by value with a `tool_addition` block in an appended `role: "system"` message. When that block's definition is identical to the tool that currently has the name, it changes nothing, which makes resending it on a retry harmless. Check that your worker really rebuilds the same name, description and `input_schema`. If the description or schema comes out different the second time, the API treats the block as a redefinition, and the new version replaces the tool from that message on.